**I assumed the Small Business plugin's onboarding would hand me a form with every question at once. Is that how it goes?**

No. The checklist for the `smb-onboard` skill, the onboarding skill in Anthropic's Small Business plugin, tells Claude to put its seven interview questions to the business owner one at a time and to wait for the full answer before moving to the next. When an answer is vague, Claude may ask a single follow-up, but the checklist says "do not drill further." An owner who answers the question about their three biggest headaches with something loose would therefore get one clarifying question at most before the interview moves on.